"Why does this transcript credit the wrong model?" asks the analyst on a meeting-notes product. The service streams summaries and saves its metadata from the opening event, yet one summary was finished by a backup after a mid-reply refusal.

With server-side fallback on the Claude API (beta, header `server-side-fallback-2026-07-01`), a refusal partway through leaves `message_start` naming the requested model. The model that answered is recorded later in the stream, in two places. One is `to.model` in the last `fallback` block, the block that marks a handover. The other is the `fallback_message` entry in the final `message_delta`. The service should save either value instead.

Three usage fields need a different label. `usage.service_tier`, `usage.inference_geo` and `usage.speed` come from `message_start`, so they describe the attempt that opened the stream, which here was the one that refused.